A finance partner at a logistics company has to put a placeholder number in next year's budget by Friday. Engineering wants Claude Code for 40 developers, and she has no usage history to work from.

Averages from enterprise deployments of Claude Code give her a starting point:

- around $13 per developer per active day
- $150-250 per developer per month
- below $30 per active day for 90% of users

For 40 developers, the monthly range works out to $6,000-10,000. She should label that figure as a rough estimate. Claude Code charges by API token consumption, and per-developer costs vary widely with model selection, codebase size, and usage patterns such as multiple instances or automation. The $30 figure describes 90% of users and is not a cap. A small pilot group with tracked usage would give her a baseline specific to her company.